Immediate answers about a document are possible when its contents are already in an AI model's initial context. If the model instead has to make separate tool calls to reach the document, the experience for the user is less smooth. In the Model Context Protocol (MCP), the way to get the content into the initial context is a resource: the server exposes the information, and the client includes the resource content in the prompt.